A key that works in several workspaces may seem to be missing when an administrator searches for it through the Claude Admin API. Such a key has the scope `{"type": "organization"}`, and no workspace filter returns it, including a filter on the default workspace, which yields only that workspace's own scoped keys. The way to see it is an unfiltered request, which covers all Developer API keys that the credential in use can list. In the Python SDK, that means calling `client.organization.api_keys.list` without `workspace_id`.

```python
client = anthropic.Anthropic()

for api_key in client.organization.api_keys.list(limit=10):
    print(f"{api_key.name}: {api_key.scope}")
```